Amazon Bedrock gives Delight.ai additional enterprise-ready infrastructure, regional flexibility, compliance alignment for some customers, and another capacity path for reliability, according to Clara Park of Sendbird's AI/ML team. Delight.ai runs Claude on Bedrock alongside the direct Anthropic API. Park said running both improves reliability in two ways: provider-level redundancy, so a slowdown or throttling event on one route doesn't automatically reach the customer, and more regional and infrastructure flexibility than a single path offers.